**From cloud account to usable bucket**

Whether your company stores data on Amazon S3 or Google Cloud Storage, that provider can host the bucket that the Enterprise Frontier Safeguards beta on Claude Platform requires. Buckets are added at the organization level: choose **Organization** on the Claude Console's Data retention page and follow the steps for your provider. Adding the bucket doesn't yet make it available to workspaces. The check that has to pass first is called **Test setup**.